When a turn is held up by a running Bash command or subagent, a person in Claude Code's interactive terminal can press Ctrl+B to push the work into the background. Applications on the TypeScript Agent SDK have a programmatic equivalent from v0.2.139. They can target one task by passing the ID of the tool call that launched it, or leave the ID out so that all foreground tasks are backgrounded together. The method on the `Query` object is `backgroundTasks(toolUseId?)`.